A podcast producer's developer got a bot into the show's Zoom interviews, but it can't capture the unprocessed sound and picture. The check it runs beforehand, `CanStartRawRecording()`, returns an error each time.

The Zoom plugin's Meeting SDK Bot (Linux) guide lists this under "Raw Recording Permission Denied". Raw recording is how a Meeting SDK bot gets PCM audio and YUV420 video frames, and the fix the guide gives lies in the account settings. An admin goes to Admin → Account Settings → Meeting → In Meeting (Advanced) and enables "Allow access to raw data (audio, video, sharing) for Meeting SDK".

The guide adds a condition: this requires a "Raw Data" entitlement from Zoom support. The producer's account admin therefore needs that entitlement as well as the setting.